**Safety records and readable conversations travel together**

An engineer on a fitness-coaching app sketches a tidy layout: safety records from Anthropic go to one bucket for the review group, and readable conversation copies go to another bucket, or get switched off to keep storage small.

Customer-owned storage in Enterprise Frontier Safeguards (EFS, in beta) doesn't support that split. Safety Cases, the records with details such as status and policy categories, and Transcripts, the readable copies of prompts and responses, are sent to the same bucket. A single workspace setting, **Safety Case and Transcript storage**, governs both, and one can't be chosen without the other.

His design should show a single bucket receiving both kinds of data. Since Transcripts might include requests that never lead to a Safety Case, he should plan who can read that bucket before he selects it.